An engineer maintaining a warehouse slotting assistant writes a script that loops over every reasoning-depth value he has heard of and replays his Claude API test requests. The lower values run normally, but the highest ones come back with a 400 error.

The likely cause is the pairing of two settings. The effort levels that a Claude model accepts depend on the `thinking` setting sent in the request, and some `thinking` settings reject the top effort levels with a 400. A model's list of effort levels alone is therefore not enough to plan an effort sweep, which is a comparison of the same requests at several values of `output_config.effort`.

He should first check which `thinking` setting his code sends, then look up which effort levels his model accepts with that setting. The sweep should contain only the levels valid for that model and `thinking` combination.